The create-viz skill of the Data Analyst plugin, in Anthropic's knowledge-work-plugins repository, sets four accuracy rules for the charts Claude builds. On bar charts, the y-axis starts at zero. There are no misleading axis breaks without clear notation. When panels are compared, their scales are consistent. Precision is kept appropriate, and the skill's example of what to avoid is showing 10 decimal places.